Pulling in the full text of a named webpage is one job, and running shell commands on files is another. Anthropic released a beta tool for each on the Claude Platform in September 2025. Retrieval of full content from specified webpages and PDF documents arrived on September 10 as the web fetch tool. Bash command execution and direct file manipulation had arrived on September 2 as v2 of the code execution tool, which took the place of the original Python-only version.